**Q: Only our ops group should touch the internal billing system. I put the workers that can reach it in their own environment on our self-hosted Claude Managed Agents server. Is that enough?**

It isn't. Within one deployment, any caller who has a role can run a session in that environment, and the session gets whatever network and files the environment's workers can reach, which here includes billing. The server API key also works across all environments. Workers are the programs that take work from the server and run the agent's shell and file tools in sandboxes. When they reach systems that only some callers may use, they count as a distinct trust level and belong in a deployment of their own. Trusted and untrusted code need the same split.